**Q: Our model inventory has one "cutoff" cell per model. For Claude Haiku 4.5 I typed Jul 2025. Good enough?**

Jul 2025 is a real figure, but it is the training data cutoff, and Claude Haiku 4.5 has a second, earlier date. Its reliable knowledge cutoff is Feb 2025, defined as the date through which the model's knowledge is most extensive and reliable.

If people will read the cell as "how recent can I trust this model to be," Feb 2025 is the right entry. The months from then to Jul 2025 fall within the training data cutoff yet past the point of most reliable knowledge. Two columns would be clearest: reliable knowledge cutoff Feb 2025, training data cutoff Jul 2025.